**Stored response has a dangling `wait` tool_use, and I'm aborting the job**

*Claude Messages API, async tools. What do I answer it with, and where does the answer go?*

Put the answer in the same message as the `failed` result. The wait tool is what Claude calls when it has nothing to do or say until a result arrives, and your application may be holding that call unanswered. The recommended answer is `A result arrived.`

```json
[
  {
    "type": "tool_result",
    "tool_use_id": "toolu_02",
    "content": "A result arrived."
  },
  {
    "type": "tool_result",
    "tool_use_id": "toolu_01",
    "content": "Job 12. This tool call was stopped before it finished. Its outcome is unknown.",
    "status": "failed"
  }
]
```

Here `toolu_02` is the wait call and `toolu_01` is the job. The rule covers any `tool_use` block without a result in the last response in `messages`. A server tool call or MCP connector call with no result follows separate rules.